**Choosing models for a project's conversation and its threads**

The model that talks with you in a Claude Code project conversation is chosen separately from the model that does the work in threads, the per-task sessions Claude starts. To pick the conversation's model, change **Coordinator**. To pick the model and effort level that new threads start with, change **Threads**. You find both under **Project settings > General**. Projects, where Claude coordinates related tasks from one ongoing conversation, are offered in public beta on Pro, Max, Ultra, Team, and Enterprise plans.